**We failed the oncall-kit replay. Can we fix the playbooks and rerun the same incidents, or relax the threshold a little?**

Neither is allowed. When the Phase 3 replay fails, the `oncall-setup` skill in Anthropic's oncall-kit tells Claude to apply the proposed playbook diffs, with human review, and re-run with fresh holdouts, meaning resolved incidents that the playbooks weren't built from. On the threshold its wording is "Never lower the bar." A team with thin history may run out of holdouts. In that case it goes to shadow with the alert-watch routine in review-only mode, rather than re-testing on incidents that the playbooks have now seen.